A screenwriting aid on Claude Haiku 5.5 has its SDK set up to hand declined requests to a second model. In testing, some halted scenes continue on the other model while others just end, and the developer suspects a bug in her setup.

The mixed result can be expected. Her setup is client-side fallback, the SDK's retry on another model after a safety classifier stops a Messages API stream. With Claude Haiku 5.5, it covers only some of the refusals that occur in a stream. The Client-side fallback reference names the retried refusals for each SDK, so she should read the entry for the SDK she uses. Server-side fallback, the retry inside the API, can't fill the gap, because it isn't available on Claude Haiku 5.5.

For refusals that aren't retried, she checks for `stop_reason` `"refusal"`, replaces the partial scene with a notice and removes the declined turn from the history.